Zero data retention (ZDR) eligibility for Claude's web fetch tool has a limit: it places no obligation on the sites being fetched. The tool retrieves webpages and PDF documents from URLs and is ZDR eligible, with restrictions for Covered Models. A site's publisher follows its own policies, though, and under them it might keep request data such as the URLs that were fetched and the metadata of the request.